A systems administrator distributes Claude Code policies to her company's developers remotely, and she has just spotted a mistake in one entry. She fears the bad entry cancelled every other policy. She also maintains a long CLAUDE.md file and wonders what decides when Claude Code complains about its length.

Claude Code 2.1.169 changed both behaviours. Remote-managed settings that contain an invalid entry now apply their remaining valid policies and surface the validation error. Before that release, the whole payload was silently dropped. On 2.1.169 her correct policies take effect, and the error is shown so she can fix the entry.

In the same release, the threshold for the "CLAUDE.md is too long" warning began to scale with the model's context window. The length that triggers the warning therefore depends on the model in use.